**The permission behind model invocation and token counting**

Calling a model and counting tokens from Claude Code on Google Cloud's Agent Platform, previously named Vertex AI, both depend on one IAM permission: `aiplatform.endpoints.predict`. There are two ways to grant it. For the more restrictive setup, create a custom role that includes that permission and nothing else. Otherwise, assign `roles/aiplatform.user`, which already includes it.